**How to set up a hand-written test class in anthropic-sdk-ruby**

These steps follow the CLAUDE.md guide of anthropic-sdk-ruby, the repository of Anthropic's Ruby SDK.

1. **Pick the file.** The generated resource tests check only shapes against the mock API server. If you patched something in `resources/*`, put the behaviour test in a hand-written file such as `test/anthropic/resources/messages/streaming_test.rb` or its `beta/` twin.

2. **Know the defaults.** `test_helper.rb` enables `parallelize_me!` and `prove_it!`. Test classes therefore run in parallel unless they opt out, and every test has to assert something.

3. **Go serial when you touch process state.** A class that touches `ENV`, WebMock (the library that the offline tests run against) or other process state opts out of parallel runs and includes the WebMock API:

```ruby
extend Minitest::Serial
include WebMock::API
```

4. **Manage WebMock's lifecycle.** Call `enable!` in `before_all`, `disable!` in `after_all` and `reset!` in `teardown`. Restore every `ENV` value that you change. A few classes use `i_suck_and_my_tests_are_order_dependent!`; the guide calls them debt and says they set no precedent.

5. **Mock sleeping if the test can retry.** In this suite `Kernel#sleep` honours the `:mock_sleep` thread variable and `Time.now` honours `:time_now`, so retry paths don't really wait:

```ruby
def setup
  Thread.current.thread_variable_set(:mock_sleep, [])
end
```

6. **Write in the local idiom.** Pattern matching is the house style in `test/`, as it is in `lib/`. Sorbet, the type checker, reads neither directory. The `case … when` form is what the typed examples use.